**We're integrating an LLM ourselves, so I'm curious: did Anthropic help Intuit tune Claude for TurboTax, or was Intuit on its own?**

Intuit collaborated extensively with Anthropic's team to optimize Claude's performance for TurboTax. Nhung Ho, Intuit's Vice President of AI, described the arrangement in Anthropic's case study: "Anthropic provides exceptional support, giving us direct access to expert researchers who help us get the most out of Claude." Ho also said, "Our close partnership has been instrumental in pushing output quality for our customers." Among its results, the case study lists increased performance and output quality through the partnership with Anthropic.